Kwame, a market analyst, wants every report that Claude drafts to have identical headings, and he is unsure how to phrase the instructions.

The writing patterns in the skill-creator skill (anthropics/claude-plugins-official) prefer the imperative form for a skill's instructions. For output formats they suggest an explicit template:

```markdown
## Report structure
ALWAYS use this exact template:
# [Title]
## Executive summary
## Key findings
## Recommendations
```

They also call it useful to include examples, which can be formatted as Input/Output pairs:

```markdown
## Commit message format
**Example 1:**
Input: Added user authentication with JWT tokens
Output: feat(auth): implement JWT-based authentication
```

One caution comes with that format: if the words "Input" and "Output" appear in the examples themselves, the writer might want to deviate from it a little. Kwame can state his steps as commands, give his headings as a template and add sample pairs.